A help-desk technician at a marketing agency is cleaning up a MacBook for an account manager, who had connected the assistant to several outside tools by signing in to them. The technician expects that deleting the app's data folder will sign her out of everything.

In Claude Desktop on third-party (3P) on macOS, it doesn't. Sign-ins to plugin servers that the user made outside **Code** stay in the macOS login keychain after the application-data directory is deleted.

There are two ways to end those sign-ins during a reset. The account manager can disconnect each server first, before the technician deletes any folders. Alternatively, the sign-ins can be revoked at each server's authorization server. Sign-ins made in **Code** are a different case: they are kept in Claude Code's own credential store and have to be removed separately.